**Q: Checking my understanding before I run this: a Claude Security scan just uses my normal Claude Code session and permissions, so the repo's hooks and git config still take effect?**

Correct. With the Claude Security plugin, both a scan and a fix run in your Claude Code session, under your permissions. The plugin's security policy says that it has no isolation layer of its own. As a result, the repository's `.git/config`, its `.claude/` settings and hooks, and everything else that your session loads from that directory apply as usual. This is part of the plugin's trust model, which treats the code being scanned as trusted.